A user leaves a chat idle for a long while, then sends another message, and the app passes the last response `id` for comparison. Too much elapsed time is one typical reason the Claude API holds no fingerprint for that `id`; a different workspace or an earlier call without the `diagnostics` object are the others. No conclusion about request changes follows. Opting in on each turn and spacing turns closely helps prevent the cache diagnostics result `previous_message_not_found`.